**Q: My real worry every pay period is whether there's enough in the bank. Does the payroll sheet in Anthropic's Small Business plugin address that, and what if it can't see my balance?**

The payroll-prep skill's run sheet has a cash line for this. When cash data is available, the line states the account balance, how much the payroll run takes and on what date. The skill's example also mentions another queued payment run and what would be left. It opens: "Account balance is USD 31,400. This run takes USD 10,652 on the 20th." Without cash data, the line says so and states the amount needed by the pay date:

> I do not have a current balance. This run needs USD 10,652 in the account by the 20th.